**Q:** I figured LlamaIndex must use its own backend, but the Cookbook's multi-document agents output is full of "HTTP Request" lines. Where are those calls going?

**A:** They go to Anthropic's `/v1/messages` endpoint. In the Claude Cookbook's Python tutorial "Multi-document agents" (published March 2, 2024), each LlamaIndex request to Claude shows up in the notebook output as:

```
HTTP Request: POST https://api.anthropic.com/v1/messages "HTTP/1.1 200 OK"
```

The notebook sets the root logger and a stdout handler to the INFO level:

```python
import logging
import sys

logger = logging.getLogger()
logger.setLevel(logging.INFO)
logger.handlers = []
handler = logging.StreamHandler(sys.stdout)
handler.setLevel(logging.INFO)
logger.addHandler(handler)
```

With that setup, a single query prints the line several times, interleaved with the Thought, Action, Observation and Answer steps of the city's ReAct agent, which reasons and calls tools in turn.